**Is there any short training on Claude for people who work at a nonprofit? I don't have a whole afternoon.**

Yes. Anthropic offers a webinar called "Claude for Nonprofits: A Staff Guide to Making Claude Useful on Day One." It runs 45 minutes, is aimed at nonprofit staff, and is available on demand. Anthropic describes the session as "built to be useful the same day." It covers both the Team and Enterprise plans and labels each one. The featured speaker is Maria Wang-Faulkner, Partner Success Manager, Beneficial Deployments at Anthropic.